After a test run, Tomás wants to look at the files a sample project actually ran with, and he also finds the full run slow. He is working on the ecosystem tests of the Anthropic SDK for TypeScript, which install the packed SDK into small projects.

The projects do not run in their repository directories. Each one runs from a temp copy placed next to a copy of `.pack/`, the directory holding the SDK tarball, so nothing resolves from the repo's `node_modules`. The temp copies of failed projects are always kept. To keep the copies of passing projects too, Tomás adds `--keep`. To run projects in parallel, he adds `--jobs N`, where N is the number of jobs.

```sh
pnpm test:ecosystem --keep --jobs 4
```